**No subscription features, but every provider-dependent CLI capability**

A developer who can use each provider-dependent capability of the Claude Code CLI, yet none of the features tied to a Claude subscription, matches the profile of Anthropic Console authentication, for example with an Anthropic API key. Two limits come with that profile. Running Claude Opus 5 in fast mode works only with provisioned access. Support for Desktop is partial, and the route to it is Claude Desktop on 3P with the Claude API.